`mcp_tool_listing` blocks appear under the `mcp-client-2026-09-15` beta, offered on the Claude API and Claude Models on Google Cloud (Anthropic managed). When the API fetches an MCP server's tool list for a response, that response starts with one such block per server fetched. Because they come first in the content, code that reads `content[0]` must skip them to reach the rest of the response.